Claude Docs and Claude Slides, introduced by Anthropic in beta on paid plans on September 16, 2026, both start from a request in a conversation. A user who asks for a document writes it together with Claude, and a user who asks for a presentation gets slides that Claude drafts. Anthropic said users can edit directly, present straight from Claude, or download as PowerPoint or PDF.